A site reliability engineer browsing Anthropic's On-Call Kit on GitHub opens a file that reads like a real chat log of an outage. Before she cites it in a team talk, she wants to know whether the event actually happened. It did not. The anthropics/oncall-kit repository includes made-up incident threads as test fixtures, and `test-fixtures/corpus/threads/INC-2025.md` says so in its heading:

```
# INC-2025 — 2026-06-05 (FICTIONAL — test fixture)
```

The thread simulates an incident from start to finish. An alerts-bot reports `runner-capacity` firing at 14:38. A responder named Mel Ortiz rules out cloud quota because the quota dashboard is green, then checks the autoscaler and compares node image and driver versions against the last known good. The root cause is a kernel update that broke cgroup limits on one pool, the fix is rolling back the node image, and metrics return to baseline at +55m.